The Pricing page that Anthropic publishes is the authority on what the Claude API charges: it lists per-model rates and the price multipliers, such as those for cache writes and cache reads. Any dollar amount or multiplier headed for a cost estimate or for code should be taken from a fresh read of that page and cited beside the figure. Recalled rates do not qualify as a source, and that holds for every Claude model, however familiar.